**apple-ads (OG Ads Manager)**

`apple-ads` is one of the components included in OG Ads Manager, a plugin in the Claude marketplace. It covers Apple Ads, formerly called Apple Search Ads, with Opus Growth. The listing says that it handles ad accounts, App Store and Apple Maps campaigns, ad groups, keywords and negative keywords, and ads and creatives.